# Three Markers in the regulatory-legal Setup, Compared

The regulatory-legal plugin in Anthropic's claude-for-legal repository stores its configuration at `~/.claude/plugins/config/claude-for-legal/regulatory-legal/CLAUDE.md`. Its cold-start-interview skill uses bracketed markers to show different kinds of unfinished or uncertain information during setup.

| Marker | Situation | Meaning |
|---|---|---|
| `[PENDING]` | The user paused the interview | The field has not been answered yet |
| `[PLACEHOLDER]` | A field is left unfilled | In a written profile, it should be a deliberate choice to skip |
| `[premise flagged — verify]` | A stated legal fact conflicts with something | The user is asked to confirm which value goes in the profile |

`[PENDING]` belongs to interrupted sessions. A user who says "pause", "stop" or "let me come back to this" gets a partial configuration with these markers on unanswered fields and a comment at the top:

```
<!-- SETUP PAUSED AT: [section name] — run /regulatory-legal:cold-start-interview to resume -->
```

The skill keeps `[PENDING]` distinct from `[PLACEHOLDER]`. A placeholder is acceptable only when the user chose it, never because a question scrolled past unanswered. To ensure that, Claude is told to list all skipped or placeholder answers before writing the practice profile, ask whether to fill any of them now, and wait for a reply.

The third marker concerns accuracy. Claude is instructed to sanity-check, where it can, any rule citation, statute number, case name, deadline, threshold, jurisdiction or registration number that the user states. A mismatch with Claude's understanding or with pasted material is raised with the `[premise flagged — verify]` tag before the fact is written. The skill's reason is that a wrong fact in CLAUDE.md carries into every future output, which makes setup, in its words, "one of the highest-leverage moments in the product."